**How a freshly decided case becomes precedent**

Precedent search in the Claude Cookbook's MongoDB Atlas fraud review agent for Claude Managed Agents considers only transactions whose status matches `DECIDED_STATUSES`. The agent's decision values are `approve` and `reject`, whereas decided cases use `approved` and `rejected`, so the Python code translates between the two vocabularies with this mapping:

```python
{"approve": "approved", "reject": "rejected"}
```

The translated value is written to the `status` field of the record in the `transactions` collection, after the decision and its audit event are stored. That update is part of `tool_record_decision`.